**The CA was added months ago. Can the lookup be skipped?**

No. When you check a server certificate that you issued for an MCP tunnel in Claude Enterprise, the only exception is a certificate authority (CA) that you added earlier in that same task. The OpenSSL trust, hostname and key commands work on local files alone, so they say nothing about the CA's status on the tunnel. Before running them, have an Owner look up the `ca.crt` fingerprint under **Certificates** on the tunnel's page and confirm that the CA is active.